**What can go wrong with tools if I run Claude Sonnet 5.5 with no up-front thinking?**

Two failures are possible when thinking is off, whether through `"between_tools"` on Claude Sonnet 5.5 or `"disabled"` on a model such as Claude Haiku 5.5. First, Claude can skip a tool call that it needs. Second, it can write the tool call out as plain text rather than actually making it. Turning off thinking on the Messages API saves time and tokens on short, routine tasks but lowers quality on tasks with several steps. The troubleshooting guide for turning off thinking has fixes for both problems. If speed was the goal, lower effort is the better first step, because Claude can still think about the rare hard request.